Priya runs desktop support at a logistics firm. She added the company's plugin catalog to the managed configuration, expecting new plugins to arrive on every laptop without anyone clicking anything. A week later, staff can see the plugins but nothing has installed itself.

In Claude Desktop on 3P, that catalog is a plugin marketplace, a `marketplace.json` file hosted in a git repository or over HTTPS. When its plugins fail to install or update automatically, the first thing to inspect is the entry's pin, if the entry needs one. Three mistakes can make an entry behave as `"available"`:

* a shortened commit SHA
* `manifestSha256` on a git source
* `ref` on a `url` source

Priya finds that she pasted an abbreviated commit SHA. Swapping in the full SHA removes that cause from her Claude Desktop on 3P entry.